**Which Claude models ignore earlier thinking when summarizing with a custom compaction prompt?**

With `instructions` set on the `compact_20260112` edit (threshold compaction, a Claude Messages API beta), these models summarize from the visible conversation alone:

- Claude Fable 5.2 and Claude Fable 5.1
- Claude Mythos 5.2 and Claude Mythos 5.1
- Claude Opus 5.6 and Claude Opus 5.5
- Claude Sonnet 5.6 and Claude Sonnet 5.5
- Claude Haiku 5.5

On them, a detail that exists only in an earlier thinking block does not reach the summary. If the task depends on such details surviving compaction, omit `instructions` (`Instructions` in C# and Go) and keep the default summarization prompt.